The Files API on Claude Platform keeps the files you upload exactly as you sent them. That includes any C2PA Content Credentials, the signed provenance manifests in a file's metadata, that an upload already carries. In the Python SDK, an upload looks like this:

```python
client = anthropic.Anthropic()
file_object = client.files.upload(file=Path("photo.jpg"))
```

If `photo.jpg` held a credential beforehand, the stored file still holds it. Anthropic's signing on the Claude API applies to supported media that Claude produces in the code execution sandbox.